**Q: So with Claude Security I'm getting Mythos 5's findings about my own code, but never the model itself. Have I got that right?**

Yes. Claude Security, Anthropic's product for scanning codebases for vulnerabilities, uses Claude Mythos 5 to scan code that the customer owns. It returns detailed findings rather than raw outputs, and it does so without exposing the model itself. In its August 21, 2026 announcement, Anthropic said this arrangement lets defenders use the capabilities of Claude Mythos 5 without the model becoming accessible to people who might misuse it.